Any connected tunnel client can receive a request, so a single call may appear on only one cluster or host of a Claude Enterprise MCP tunnel. Unless your procedure singles out one install, keep calling until each shows a fresh line. The calls come from an organization member who signs in with **Connect** from claude.ai's connector settings and has Claude use a connector tool. You then have 2 minutes to look in the `mcp-proxy` log.